Say your MCP server runs at `https://my-mcp-server.example.com/sse` and a Claude Managed Agents (beta) agent should know about it. That address matters twice. The vault attached to the session holds credentials for this exact server URL, and the agent definition carries the address in a `url` field. Next to `url` sit a `name` and the type value `"url"`, and the whole object goes into the `mcp_servers` array of the `POST /v1/agents` JSON, sent with `anthropic-beta: managed-agents-2026-04-01`:

```json
{ "type": "url", "name": "my-tools", "url": "https://my-mcp-server.example.com/sse" }
```